**Q: So a one-off wrapped command with no session behind it still counts as "running" and blocks a profile grant change on Windows?**

That's right. In Anthropic Sandbox Runtime (srt) on Windows, every session counts, whatever it was given. Calling `initialize()` registers the session with `srt-win`. A command wrapped with no session behind it registers itself for as long as it runs, which costs one more acquisition of `srt-win`'s lock per such command. This matters because srt writes, refreshes and removes the profile read grant only while none of your sandbox sessions or commands is running.